**How many model calls per submission? And does it read images?**

One call, and yes. In Anthropic's "Content policy enforcement with Claude" cookbook, the stage called the extractor reads each submission, both its text and its image, into typed fields using a single API call to Claude. The cookbook states that this call is the entire per-review cost. The verdict itself comes afterwards from a rule engine written in plain Python, which makes no model calls.